**One approval counted out of two required**

A GitHub pull request can show one of two approvals before any reviewer has acted, because its author usually already counts toward the total that the policy asks for. The fix is to request an approval from someone with write access. Check the wording too: when specific people or a team are named and "any person" is absent, the count covers their approvals alone. Claude Approvals reports the general case with the check title **Waiting on human review from any person (1/2)**.